Priyanka is writing typed response models for a publishing company's internal client. She has reached the call that removes an uploaded manuscript from the Claude API, and she needs to decide which fields her model should declare and which may be missing.

The Claude API's Delete File endpoint, `DELETE /v1/files/{file_id}`, returns a `DeletedFile` object with two fields. The `id` field is a string containing the ID of the file that was deleted. The `type` field names the deleted object type and is optional. For file deletion its value is always `"file_deleted"`, and that is also its default.

Her model thus declares `id` as a string and `type` as an optional field whose only value is `"file_deleted"`. She can compare the returned `id` with the ID she sent in the path.